After a mobile app company began requiring the Claude Code sandbox, its iOS developers noticed that Claude could no longer use its tools for the iOS Simulator pane in the Claude desktop app. The company's managed settings have `sandbox.enabled` set to `true` and `sandbox.allowUnsandboxedCommands` set to `false`.

For that configuration, the `allowMobileSimulatorToolsOutsideSandbox` managed setting lets Claude use its simulator tools:

```json
{
  "allowMobileSimulatorToolsOutsideSandbox": true
}
```

The administrator should know the trade-off first: builds and apps that Claude starts with these tools run outside the sandbox. The setting requires Claude Desktop v5.1231.0 or later. The desktop app reads the key, and the terminal CLI ignores it, so it changes nothing for developers who run Claude Code in a terminal.